**Checking whether a model judge was fooled**

*New to eval hill-climbing on a Claude app. My grader is a model-as-judge, and this round's gain is too big to believe. What do I actually do to verify it, and where do I note my doubt?*

Pull a handful of the round's outputs and read them yourself. Your aim is to confirm that the judge isn't rewarding a surface pattern the change happened to introduce. Show those outputs to the person who owns the eval. Then add a one-line `suspicious` string to that round's `summary.json`:

```json
{
  "suspicious": "Gain exceeds what the edit explains; judge may be rewarding the new bullet format"
}
```

That field keeps the concern attached to the variant, and the full report viewer displays it as a warning badge.